Fatima administers a fleet of Windows PCs. Earlier, she set a retention period for Claude Code in the per-user part of the registry, `HKCU`. Now she is preparing a small managed settings file that requires developers to sign in to the organization, so that her Enterprise Admin Console settings apply.

Deploying that file would leave her retention period unread, because Claude Code ignores `HKCU` once the computer has managed settings. The fix is to carry the value over: she adds it to the same file under the key `cleanupPeriodDays`, next to `forceLoginOrgUUID`, `enforceAnthropicSignIn`, and `requiredMinimumVersion`. The last two keys don't belong on PCs that also run Claude Desktop on the organization's provider, since they can stop Claude Desktop's sessions.